# Review notes: user input handling in a new MCP client and server

These comments review a proposed implementation against Model Context Protocol (MCP) version `2026-07-28`. The proposal has the client send its capabilities only on its first request, stop when the server asks for input, and use sampling and roots for two new features.

**Comment 1: send capabilities every time.** MCP at this version is stateless, and each request must stand on its own. The client should attach the protocol version and its capabilities to all requests. Capabilities belong in `_meta.io.modelcontextprotocol/clientCapabilities`. Since this client will handle elicitation (a server's request for input from the user), it should declare elicitation handling there. Both parties must then respect what has been declared throughout the interaction.

**Comment 2: `InputRequiredResult` is a step in the flow.** A server that needs client input replies to the request with an `InputRequiredResult`, which may contain, for example, `elicitation/create`. The client should continue as follows:

1. Ask the host, the application process that created the client, to get input from the user.
2. Receive the user's response from the host.
3. Send the original request to the server again, this time with the input.
4. Take the server's response and pass it to the host, which updates the UI or responds to the model.

The resent request is a request like any other, so it also carries the version and client capabilities.

**Comment 3: remove sampling and roots.** Sampling requests and roots requests travel through `InputRequiredResult` too, but both have been deprecated as of protocol version `2026-07-28`. New implementations should not use them, and this code is new.